**Q: Once a Zoom RTMS stream is running, how can I tell audio from chat from everything else coming in?**

Read the `msg_type` field of each message on the media WebSocket. The RTMS lifecycle guide in the partner-built Zoom plugin (part of anthropics/knowledge-work-plugins) assigns five numbers to media data: 14 is audio, 15 is video, 16 is screen share, 17 is transcript and 18 is chat. The guide's handler parses each incoming message with `JSON.parse(data)` and uses a `switch` on `msg.msg_type` to send it to the right code. Keep-alive requests, `msg_type: 12`, arrive on that socket too, so the same `switch` includes a case for them.